**Finding which tool Claude called and with what arguments**

To run a Wolfram Alpha lookup for Claude, Python code needs the tool's name and its arguments. The April 3, 2024 Claude Cookbook recipe (Python `anthropic` SDK, model `claude-haiku-5-5`) dispatches on them like this, where `wolfram_alpha_query` is the recipe's function that calls the Wolfram Alpha LLM API:

```python
def process_tool_call(tool_name, tool_input):
    if tool_name == "wolfram_alpha":
        return wolfram_alpha_query(tool_input["search_query"])
```

Claude supplies both values in one content block: `name` holds `wolfram_alpha`, and `input` holds an object such as `{'search_query': 'square root of 1764'}`. The same block includes an `id` beginning with `toolu_` and is identified by `type='tool_use'`.